**Q: I believe the ai-governance-legal `/ai-inventory` skill puts both exam proctoring and individual credit scoring in high-risk areas. Do I have that right?**

Yes. Both appear in the skill's summary of EU AI Act Annex III, the list of high-risk areas, which it tags for verification against the current text. Proctoring falls under education and vocational training, together with access, evaluation and monitoring prohibited behavior. Credit scoring for individuals falls under essential private and public services, alongside public benefits, risk assessment and pricing for life/health insurance, and emergency dispatch. The summary details two neighboring areas as well. Critical infrastructure covers digital infrastructure, road traffic and the supply of water, gas, heating and electricity. Employment covers recruitment, selection, promotion, termination, task allocation, monitoring and performance.